**Q: My Zoom App should show different controls to the person running the meeting than to everyone else. How can I tell who the current user is and whether they've signed in?**

Use `zoomSdk.getUserContext()` in the Zoom Apps SDK (`@zoom/appssdk`). According to the API reference in the Zoom plugin for Claude, it returns four fields: `screenName`, `role`, `participantId` and `status`.

```javascript
const user = await zoomSdk.getUserContext();
// { screenName, role, participantId, status }
// role: 'host' | 'coHost' | 'attendee' | 'panelist'
// status: 'authorized' | 'authenticated' | 'unauthenticated'
```

For your controls, check `role`, which is one of `'host'`, `'coHost'`, `'attendee'` or `'panelist'`. Note the capital H in `'coHost'`. For the sign-in question, read `status`, whose three values are `'authorized'`, `'authenticated'` and `'unauthenticated'`.